**Quick reference card: images with `ant messages create`**

The `ant` CLI sends Claude Messages API requests from a shell. Claude reads images as well as text, and an image request can be written as YAML inside a heredoc that opens with `ant messages create <<'YAML'`.

**Formats Claude supports**

| Format | Media type |
| --- | --- |
| JPEG | `image/jpeg` |
| PNG | `image/png` |
| GIF | `image/gif` |
| WebP | `image/webp` |

**Source types**

The `source` of an `image` block says where the picture comes from. A `base64` source carries the encoded image in the request, with a `media_type` and a `data` field. A `url` source points at the image, and the example below gives it nothing beyond `type` and `url`.

**Image at a web address**

```bash
ant messages create <<'YAML'
model: claude-opus-5-6
max_tokens: 1024
messages:
  - role: user
    content:
      - type: image
        source:
          type: url
          url: https://platform.claude.com/docs/images/vision-example.jpg
      - type: text
        text: What is in the above image?
YAML
```

**Image in a local file**

Keep the rest of the request and swap in this `source`:

```yaml
source:
  type: base64
  media_type: image/jpeg
  data: "@./vision-example.jpg"
```

No separate encoding command is needed. The `@` in front of the path makes `ant` encode a binary file as base64 automatically. To get the sample file first, run:

```bash
curl -sSo vision-example.jpg \
  https://platform.claude.com/docs/images/vision-example.jpg
```

When the local file is a PNG, GIF, or WebP image, change both the path and the `media_type`, using the matching row of the table.